**`dictation stopped: the prompt changed`**

`dictation stopped: the prompt changed` is the footer message that Claude Code shows when a tap-mode voice recording ended because the text in the prompt changed, for example because the user typed in it. Tap mode is the dictation mode that starts and stops with single taps of the dictation key, `Space` by default. To dictate again after this message, send or clear the prompt first.